**Q: Self-hosted Managed Agents has a ZDR carve-out. Does a similar carve-out exist for HIPAA, maybe for some other part of the product?**

No. The two statuses are worded differently. Zero data retention (ZDR) for Claude Managed Agents is "Not eligible" with one exception, self-hosted Managed Agents under Legacy ZDR. HIPAA is "Not eligible" with no exception attached, and that status applies to all Managed Agents sub-features.

Cloud sandboxes, the isolated Linux containers that sessions get from a `type: cloud` environment, are one of those sub-features. A project that requires HIPAA eligibility cannot obtain it from any part of Claude Managed Agents, which is in beta. The applicable endpoints are `/v1/agents`, `/v1/sessions` and `/v1/environments`.